Ahmed, a newsroom developer, had an agent browse his paper's message archive to find material for test questions. Its first call returned an enormous batch of messages, leaving little room for anything else.

The MCP Server Evaluation Guide in the mcp-builder skill of Anthropic's anthropics/skills repository warns about this in step 4, Read-Only Content Inspection, where an MCP server's tools are used to find content: some tools may return lots of data and cause the explorer to run out of context. Its remedy has three parts. Exploration should use incremental, small and targeted tool calls. Every tool call request should use the `limit` parameter to keep results to fewer than 10. Further results should be reached through pagination. Ahmed reruns the exploration with a small `limit` and pages through the archive a few messages at a time.